**Where `/web-setup` runs**

`/web-setup` is a command of the Claude Code CLI, not of your shell. It connects GitHub for Claude Code cloud sessions using your GitHub CLI token. Start Claude Code from the shell first:

```bash
claude
```

Once the Claude Code prompt is up, type the command there:

```text
/web-setup
```